Crop, zoom and code-running tools for images let Claude Sonnet 5.5 read dense charts and technical drawings markedly more accurately. How much they help depends on the input and on effort, the main control for how much the model thinks. Charts benefit at every effort level. Technical drawings benefit only at `high` effort and above, with the biggest gains at `xhigh` and `max`.